Some teams want several people to sign off before code committed by an AI agent can merge, while leaving purely human pull requests alone. Anthropic says it applies such a gate internally to each PR that an agent authored, and it has published the same gate for other repositories. The rule demands N human approvals whenever a PR includes commits from Claude, Claude Code or a bot identity you configure. It ships as a GitHub Action named Agent Approval Check, found under `agent-approval-check` in anthropics/claude-code-action.